One Claude API response may ask for a click, some typed text and a screenshot all together. The several `tool_use` blocks look the same as they would in parallel tool use, yet the application must not execute them at the same time; they run one after another. With the computer use toolset (`computer_toolset_20260801`), such a multi-block response is known as a batch action.